**Q: One skill on an MCP server got updated and my host's digests for it are stale. Do I really have to pull the whole skill catalog again?**

No, call `skills/get` again for that one skill. SEP-2640, the MCP Skills Extension created on 2026-04-23, defines a `skills/get` result as a point-in-time snapshot, exactly as an entry in a `skills/list` result is. It describes the skill as the server holds it at that moment, including the digests (SHA-256 hashes) of its files.

Re-calling the method with the URI of the skill's `SKILL.md` is how a host refreshes one skill's digests without re-enumerating the catalog:

```json
{
  "jsonrpc": "2.0",
  "id": 5,
  "method": "skills/get",
  "params": {
    "uri": "skill://pdf-processing/SKILL.md"
  }
}
```

Be aware that a changed `resources` set revokes any content-bound approval for the skill.